Many small calls and a few very large calls load the Claude API in different ways, and the API has a per-minute measure for each. The count of calls is capped as requests per minute (RPM), and the volume of tokens is capped as tokens per minute (TPM). Together these maximums are the rate limits of an organization's usage tier, and the Claude API applies a token bucket algorithm to do the rate limiting.